`tunnel-domain` is a key in the `mcp-tunnel` Kubernetes Secret, which the setup component of Anthropic's MCP tunnel Helm chart creates during a programmatic-access install (MCP tunnels are a Claude Platform research preview). Its value is the tunnel's domain, which an operator needs in order to verify the deployment. The command below extracts the value and decodes it from base64.

```bash
kubectl -n mcp-tunnel get secret mcp-tunnel \
  -o jsonpath='{.data.tunnel-domain}' | base64 -d
```